An engineer at a bike-share company changes employers within the same corporate group and tries to pick up a Claude Code conversation about the station-mapping service. The conversation began under the old organization, and continuing it now returns a 403 error. Trying a different Claude model makes no difference.

Changing models doesn't help because this error can occur on any model. In Claude Code and the Claude Agent SDK, a conversation that came from another organization can be refused with a 403, and continuing it takes a credential from the organization where it started.

Order matters. The engineer first unsets any key or token belonging to another organization, since a leftover one can override the other credentials. Only then does the engineer supply the original organization's credential. If that organization is out of reach, the remaining option is a new conversation.